**What does an empty `tags` object on a project mean?**

*Get project details gave me `"tags": {}`. Did the lookup silently fail?*

A failed read looks different: if Claude's Compliance API can't read a project's tags, the request returns a 503 error. An empty object is a normal answer. The `tags` object, which maps each tag key to its current value (for example `{"cost_code": "CC-4410"}`), is never `null`. It's `{}` in cases such as a deleted project or a Claude Enterprise organization that isn't eligible for tags.

You're calling the right endpoint, too. Get project details returns tags and List projects doesn't, so collecting them takes one details call for each project.